**Q: Quick reference, please: inputs and outputs for the three tools in the Claude Cookbook customer service agent?**

The Python recipe (April 3, 2024) defines three client-side tools for the Claude API, and each takes exactly one required string parameter.

`get_customer_info` needs `customer_id` and returns the customer's name, email and phone number. `get_order_details` needs `order_id` and returns the order ID, product name, quantity, price and order status. `cancel_order` also needs `order_id`, and it cancels that order.

With the recipe's sample data, calling `get_order_details` with `{"order_id": "O2"}` returns the product "Gadget B", quantity 1, price 49.99 and status "Processing".